# Code review: a launch script for testing Events webhooks in the MCP Inspector

A teammate wants the MCP Inspector web client to receive webhook deliveries from a server's Events extension and submitted this script, where `$TUNNEL_URL` and `$TUNNEL_HOST` hold the tunnel's URL and hostname:

```bash
# tunnel, in another terminal: ngrok http 127.0.0.1:6274
export MCP_WEBHOOK_PUBLIC_ADDRESS="$TUNNEL_URL"
export MCP_INSPECTOR_ALLOWED_HOSTS="$TUNNEL_HOST"
export ALLOWED_ORIGINS="$TUNNEL_URL"
mcp-inspector --web --dev
```

**Tunnel and address: approved.** An MCP server delivers webhooks only to a public `https` address, so a tunnel to the UI port is needed. `cloudflared tunnel --url http://127.0.0.1:6274` would also work. The URL could equally be given with `--webhook-public-address` or in **Client Settings → Webhook receiver (Events)**.

**The two allow-lists: blocking.** A tunnel forwards the entire port, not one route. With default settings and `--web`, a request under the tunnel's hostname can reach only the webhook receiver and `/healthz`. Adding that hostname to either variable would serve the Inspector's page and its API token to anyone who has the URL. Remove both lines.

**`--dev`: blocking.** This flag runs the Vite dev server and should not be used behind a tunnel.

```bash
export MCP_WEBHOOK_PUBLIC_ADDRESS="$TUNNEL_URL"
mcp-inspector --web
```

**One note for testing.** If the server signs deliveries with ed25519 (the `v1a,` signature), its public keys belong in its Server Card under `extensionsInfo["io.modelcontextprotocol/events"].webhooks`. After you pick **Use the Inspector's receiver**, the subscribe form shows the keys by `kid` and any egress IP ranges when the card is trusted, meaning it was fetched over HTTPS from the remote URL's own origin without a cross-origin redirect. For an untrusted card the form says why they aren't used.